`/model opusplan` is a built-in Claude Code setting that uses Opus while planning and Sonnet for execution.

```
/model opusplan
```

The split puts Opus where its deeper reasoning pays off most, which is writing the plan itself. Once a good plan exists, carrying it out is mostly mechanical, and Sonnet handles that at a fraction of the cost. Exact model names, versions and availability change over time, and running `/model` shows what a given account can use.